**We pinned the `anthropic` Python package a while ago and it still works. Any reason to upgrade before relying on the Managed Agents session tool runner?**

There is one that concerns permissions: an older runner can run a custom tool call that was denied. Use the latest Anthropic Python SDK with it.

The session tool runner, `client.beta.sessions.events.tool_runner`, is the beta helper in Claude Managed Agents that executes custom tool calls on your side, sends their results and reconnects. It is meant to run the calls that are allowed, while your own event loop sends confirmations for paused ones. On an older version, a denial may not keep your tool function from executing, so move the pin to the latest release first.